**Sorry if this is basic, but where does my question go in the JSON I send to Claude? Is there a single prompt field at the top?**

Your question goes inside `messages`, which is an array. Each item is an object with a `role`, such as `"user"`, and a `content` string holding the text. The starter request for Claude's Messages API in the Claude Platform quickstart has three fields in total: `model`, set to `"claude-opus-5-6"`, `max_tokens`, set to `1000`, and `messages`.

```json
{
  "model": "claude-opus-5-6",
  "max_tokens": 1000,
  "messages": [
    {
      "role": "user",
      "content": "How do I keep basil alive indoors?"
    }
  ]
}
```

Send that body in a `POST` to `https://api.anthropic.com/v1/messages`.